**Code enforcement of approvals with async tools**

Enforcement in your own code is the main protection for risky steps, such as a deploy, a refund or a payment, in a Claude Platform application with async tools. It means that the application itself requires the approval or check before the step runs. The need comes from timing: Claude keeps working while an async call runs, so it can call the risky tool before the approval or check has passed. Claude's reading of a tool result shouldn't be what holds the step back.